Rig counts, OPEC production and refining spreads are among the energy market data that one Claude marketplace plugin supplies on top of its live spot prices. The same MCP server also offers futures curves and historical data, along with price alerts and market briefs that span multiple commodities. Its name on claude.com is "OilPriceAPI — Oil, Gas & Commodity Prices".